`backgroundTasks(toolUseId?)`, the TypeScript Agent SDK method (v0.2.139 or later) that sends running Bash commands and subagents to the background, resolves to a boolean in sessions where background tasks are enabled. It is `true` when a task was backgrounded or when `toolUseId` was omitted, and `false` when the given `toolUseId` matched no foreground task. If background tasks are disabled for the session, for example with `CLAUDE_CODE_DISABLE_BACKGROUND_TASKS`, the promise rejects and nothing is moved.

```typescript
// q is the Query object returned by query()
const moved = await q.backgroundTasks(toolUseId);
if (!moved) console.log("No foreground task matched that ID");
```